Covering a data pipeline's whole lifecycle means writing Airflow DAGs, the definitions of pipelines, to best practices, finding out why a pipeline failed, following data lineage, profiling tables in a warehouse, and handling deployments locally and in the cloud. One plugin in the Claude marketplace says in its listing that it gives Claude 22+ specialized skills across that range. Its name is Astronomer Data Agents, and it is built for Apache Airflow and Astronomer.